**My integer parser choked on `"period_to_date_spend": "12050.5"`. Aren't these values whole cents? Also, can I trust a zero?**

Spend can include fractions of a cent. In the Claude API's List Effective Spend Limits response (Claude Enterprise organizations only), `period_to_date_spend` is the member's spend so far in the current period, sent as a non-negative decimal string in the minor unit of `currency` (cents for USD). Metered usage is not rounded to whole cents, so the value may carry up to three decimal places. Parse it as a decimal: `"12050.5"` in USD is 12,050.5 cents.

A zero is ambiguous. The field reads `"0"` when the spend reading is temporarily unavailable, so that value alone doesn't prove the member spent nothing.